**`output_config.format` or `strict: true`: which of these is "structured outputs" on Claude Platform?**

Both are. Structured outputs is the name for a pair of features, and each one controls a different part of the exchange with Claude:

- **JSON outputs**, configured through `output_config.format`, set the format of Claude's response. You supply a schema, and Claude's answer is JSON that follows it.
- **Strict tool use**, turned on by setting `strict: true` on tools, guarantees schema validation on tool names and tool inputs.

Pick by asking what your code consumes. A parser that reads Claude's reply calls for JSON outputs, while a function that receives the arguments of Claude's tool calls is protected by strict tool use.